Claude Fable 5.2, whose model name is `claude-fable-5-2`, is offered on six platforms. They are the Claude API, Amazon Bedrock (through `bedrock-runtime`), Claude Platform on AWS, Claude Models on Google Cloud (Anthropic managed), Claude Models on Google Cloud (Google managed), and Microsoft Foundry. For the Claude API specifically, no access approval is required before a developer starts sending requests to Claude Fable 5.2.